To have Claude review a change, put it up as a pull request, and stay on it afterward, type `/ship` at the Claude Code prompt. The follow-up, which Claude carries out from your own session, is known as a watch. Four hosts are supported: Azure DevOps, Bitbucket, GitHub, and GitLab. What the command opens is a pull request or a merge request.